An operations lead is deciding whether her team should hand exported accounting workbooks to an assistant. Before agreeing, she wants to know what happens between the upload and the answer.

The tres-report-analyzer skill, part of the TRES Finance plugin for Claude Code, follows three steps with a TRES Finance XLSX export. First, it identifies the report type from the file's tab names and column headers. Second, it runs an analysis script, `scripts/analyze_report.py`, which performs report-specific checks. Third, it presents the findings in a structured summary with the most important items first.

Identification comes first because the checks depend on the report. A reconciliation report is examined for passing and failing check columns, while an ERP report is examined for missing account mappings and failed syncs. Her team receives a ranked summary whose checks match the report they uploaded.